**Design note: periodic access reviews for Claude Platform workspaces**

**Context.** Workspaces separate our Claude API usage within one organization. The recommended practices are to plan the structure around billing, access control, and usage tracking before creating anything, to choose names that reveal purpose (such as "Dev - Internal Tools"), to configure spend and rate limits against surprise costs and unfair resource distribution, to monitor usage, and to review membership periodically. This note covers the membership review.

**Role changes are reviewed as access changes.** Promoting someone to organization admin or billing opens all workspaces to them automatically. Demoting an admin or billing member to user or developer closes all workspaces except those where the person holds a manually assigned role. After each demotion, the reviewer checks which manual assignments remain.

**Removals are checked against running code.** A personal API key stops working in a workspace shortly after its user is removed from that workspace. A service account key behaves the same way when its service account is removed. Before either removal, the reviewer finds out what depends on the key.

**Shared services use service account keys.** Such a key keeps working even when the user who created it is removed, so a service does not fail because its original author moved on.

**Organization removal is final for personal keys.** When a user leaves the organization, their personal keys are archived. A later re-invitation does not bring those keys back, so our steps for a returning member include creating new keys.